The opening message of a running Claude conversation should be kept exactly as it was last sent. Preserved thinking replays earlier `thinking` blocks and checks that the conversation before each one is unchanged, so altering the first message is an edit. One exception exists: deliberately moving a file out of the opening message or out of `system`. That move still invalidates all earlier thinking, so it is paired with deleting all earlier `thinking` and `redacted_thinking` blocks, once and between tool rounds, as a recorded strip.